**Q: steps to swap a repo token on a Managed Agents session, Java?**

There are two. First you need the ID of the repository resource, because a mounted GitHub repository is tracked as a resource of the session. Then you send the new token in an update. Both calls are in the beta part of the Anthropic Java SDK:

```java
import com.anthropic.models.beta.sessions.resources.ResourceUpdateParams;

// Step 1: find the resource ID
var listed = client.beta().sessions().resources().list(session.id());
var repoResourceId = listed.data().get(0).asGitHubRepository().id();

// Step 2: send the new token
client.beta().sessions().resources().update(repoResourceId, ResourceUpdateParams.builder()
    .sessionId(session.id())
    .authorizationToken("ghp_your_new_github_token")
    .build());
```

Note that `get(0)` takes the first resource in the list, so this lookup fits a Claude Managed Agents session whose first resource is the repository you want to change.